**Q: Why does the regulatory-legal redraft skill ask about the version of my policy, and does pasting the text change anything?**

The policy-redraft skill in anthropics/claude-for-legal requires confirming the version first, because a redraft against an outdated policy creates divergence. Given a file, Claude is to ask, "Is this the approved version of the policy, and is it the latest?" and record your answer in the reviewer note. Pasted text is trusted but flagged in that note: "Policy text was pasted directly; I assumed it was the current approved version. Confirm before applying." If you supply neither a file nor pasted text, the skill tells Claude to ask for one and not to guess the policy text from the gap tracker or from web search.